**`/v1/agents`, `/v1/sessions`, `/v1/environments`: endpoints under the GitHub access data rules**

`/v1/agents`, `/v1/sessions` and `/v1/environments` are the three endpoints to which the data-handling status of GitHub access in Claude Managed Agents (beta) applies. That status has two parts. The feature is not eligible for HIPAA. It is also not eligible for zero data retention (ZDR), except for self-hosted Managed Agents under Legacy ZDR.